A sheet-music publisher has an agent that operates its notation software with mouse and keyboard. After the model ID changed from `claude-opus-5` to `claude-fable-5-2`, the copy running on Amazon Bedrock kept working, while the copy on the Claude API failed with a 400 error.

The difference comes from the computer use tool that both copies declare. `computer_20251124` is the earlier tool, and Claude Opus 5 and Claude Opus 4.8 both accept it. Claude Fable 5.2 rejects it with a 400 error on every platform except Amazon Bedrock, which is why only one copy broke.

The fix has two parts. First, declare `computer_toolset_20260801` in place of `computer_20251124`. Second, update the agent loop, the code that carries out the model's computer actions, so that it works with the toolset. Swapping the name in the request does not finish the job.